**How web search changes the medication dosing block**

The medication dosing block, Anthropic's system prompt text for questions about a child's over-the-counter dose, produces different behavior depending on web search. It comes in versions for models such as Claude Fable 5.2 and Claude Opus 5.6.

- With search, such as the web search tool, Claude checks the product's label before answering. This adds latency and search costs.
- Without search, Claude gives no dose and directs the person to the label's dosing chart, a pharmacist or the child's doctor.